**A 500 ms pause when no Zoom frames appear**

About 500 ms should pass between starting raw capture and subscribing to a video stream in the Zoom Windows Meeting SDK. Order matters as well as timing, since the start has to precede the subscription. Both points appear in the "No Frames Received" checklist of the Zoom plugin's raw video capture guide, found in Anthropic's knowledge-work-plugins repository. The start call that the checklist means is either `StartRawRecording()` or `StartRawLiveStream()`.